To keep transcripts tidy, the developer of a fleet-maintenance scheduler wrote a cleanup step. Whenever the tool loop has asked Claude Sonnet 5.5 for a status update, the cleanup deletes that message before the next request goes out, on the theory that a one-turn nudge has served its purpose.

That step should be removed. These reminders are turn-scoped system messages (in beta), appended after the latest tool results when the model has been silent for several steps. Each one should stay in the conversation history on every later request. Leaving it in place keeps two things intact: the prompt cache and preserved thinking.

The way to limit reminders to Claude Sonnet 5.5 is to send fewer of them, stopping after two or three if the turn stays quiet, while retaining the ones already sent.